A technical writer keeps the team's style rules in a separate document and wants Claude to have them every time a session starts, without pasting the whole text into the project's instruction file.

Since Claude Code 0.2.107, a CLAUDE.md file can import other files. The mechanism is a line starting with `@` followed by the path. Added to `./CLAUDE.md`, it makes Claude Code load that additional file on launch:

```markdown
@path/to/file.md
```

She replaces the placeholder path with the location of her style document and saves `./CLAUDE.md`. The next time Claude Code launches in that project, the imported file is loaded along with it, and the style rules stay in their own document.